A QA team is wiring Claude into a web-app testing harness. Their handler reads `input["action"]` to decide what the browser should do, and it crashes because that key is never present.

With the browser use tool (`browser_toolset_20260801`) on the Claude API, no `action` field exists. The operation is identified by the `tool_use` block itself. Its `name` is the member tool, meaning one browser operation such as `navigate`. The block also carries `"toolset_name": "browser"`, and `input` contains only that member's parameters:

```json
{
  "type": "tool_use",
  "id": "toolu_01NRLabsLyVHZPKxbKvkfSMn",
  "name": "navigate",
  "toolset_name": "browser",
  "input": { "url": "https://example.com/docs" }
}
```

The fix is to confirm that `toolset_name` is `browser`, choose the handler from `name`, and pass it `input`. Here the handler for `navigate` receives just the `url`.